Three-dimensional learning targets, in science lessons built by the `k12-lesson-plan-creation` skill from Anthropic's anthropics/k12-teacher-skills repository, are written as three separate bullets. Each bullet covers one dimension and carries that dimension's spelled-out name as its label. The three labels are Science and Engineering Practice, Disciplinary Core Idea and Crosscutting Concept.